The ID of a deleted Skill shows up twice in the Claude API's response to a Delete Skill request, and the two values never differ:

```json
{
  "id": "skill_01JAbcdefghijklmnopqrstuvw",
  "skill_id": "skill_01JAbcdefghijklmnopqrstuvw",
  "type": "skill_deleted"
}
```

Of these two fields in the `DeletedSkill` object, the one to use is `skill_id`. The other, `id`, is marked deprecated, so a client that still parses it should move to `skill_id`.